`/client-letter` and `/status client` are the two replacements for the deprecated `plain-language-letters` skill in the legal-clinic plugin (Claude for Law School Clinics) of Anthropic's claude-for-legal GitHub repository. The first handles routine correspondence and the second handles substantive client status updates. Both apply the plain-language standards found in CLAUDE.md, which concern reading level and the rule of no jargon.